# Design note: keeping Claude Tag configuration in a repository

**Scope.** Our Claude Enterprise organization will keep Slack configuration in version control and apply it with a Python script through the Claude Tag API, which is in beta. Repository-held configuration is one of four typical reasons to adjust Claude Tag settings. The others are switching Claude on or off in a single channel, making a workspace's channels behave the same, and approving each channel before Claude answers there. We don't use Terraform. A team that does should manage Claude Tag with Terraform and skip a script like this.

**Channel identity.** Each entry starts from Slack's own workspace and channel IDs. The script resolves them to the Claude Tag API's channel ID, prefixed `slch_`, and stores the result:

```python
import anthropic

client = anthropic.Anthropic()

page = client.beta.organization.claude_tag.slack_channels.list(
    slack_workspace_id="T01ABCD2EFG",
    slack_channel_id="C05HJKL6MNP",
)

channel_ids = [channel.id for channel in page.data]
```

**Changes that need a second reviewer.** Two kinds of edit have effects beyond the stored value.

The first is any change to `guest_policy`, the setting for what Claude does while a Slack guest is present. On a channel, the change can end Claude's running sessions in that channel. On a workspace, it can end them in the channels inheriting the policy.

The second is any `null`, which clears a setting so that the inherited value applies. Clearing can expand where Claude answers. With a stored `false` gone, Claude can become active, and with a `restrict` guest policy gone, Claude can start answering while a guest is in the channel.